**`mint_dev_token.py`**

`mint_dev_token.py` creates a fake token for running the Claude in Office Python bootstrap reference server (anthropics/financial-services repository) locally. It accepts `--oid` and `--group` flags, and the README's sample values are `alice` and `investment-banking`. The local run also sets `TENANT_ID` to `dev-tenant` and starts the server in the background with `DEV_JWKS_PATH` pointing to `dev_jwks.json`. The README warns never to set `DEV_JWKS_PATH` in a deployed environment.

```bash
pip install -r requirements.txt
export TENANT_ID=dev-tenant
TOKEN=$(python mint_dev_token.py --oid alice --group investment-banking)
DEV_JWKS_PATH=dev_jwks.json python app.py &
```